**When a Claude Code plugin command uses an MCP tool, do I have to build the call payload myself?**

No. The tool-usage reference of the mcp-integration skill, part of Anthropic's plugin-dev toolkit for Claude Code, says that Claude automatically structures tool calls based on the tool's schema, the definition of the parameters that an MCP (Model Context Protocol) tool accepts. The reference illustrates this with a call that Claude generates internally, where `toolName` holds the full tool name and `input` holds the parameters:

```typescript
// Claude generates this internally
{
  toolName: "mcp__plugin_asana_asana__asana_create_task",
  input: {
    name: "Review PR #123",
    notes: "Code review for new feature",
    workspace: "12345",
    assignee: "67890",
    due_on: "2025-01-15"
  }
}
```

Each tool's schema can be viewed with the `/mcp` command.